Claude Managed Agents requires an update to each agent that sets `speed: "fast"` on Claude Opus 4.8, since fast mode was removed for that model on November 30, 2026. To keep an agent on Claude Opus 4.8, send a `model` object that leaves out `speed` and repeats the settings that you want to keep. The update produces a new agent version. Putting that version to use takes the same changes that are needed when a model is retired.